After a week of eval runs, a developer reducing Claude API spend for a podcast show-notes generator has a passing configuration and several combinations of model and effort still untried. He has no rule for when to quit.

An eval-driven cost search over model tiers and effort levels has one. The incumbent is the passing cell currently held, and c* is its cost. Stop when two conditions hold together. First, no unprobed cell projects under c*. Second, the extension trigger is quiet. That trigger fires when the top row's low-effort cell fails and the row's passing cells price near the tier held above the grid, and it calls for probing that tier's low cell first.

He projects each untried cell and finds all of them above c*. His top row passed at low effort, so the trigger never fired. The incumbent is the answer.